A reply timestamp dated in the future made one record look like the hottest lead in the pipeline, when it was a corrupt record with no recent contact at all. Scoring by recency causes this, since a future date counts as the most recent possible. Checking each date against today's date before it is scored, and handling future dates as if they were empty, keeps such records from rising. The instruction comes from Anthropic's Small Business plugin, in its "Absent is not zero" guidance.